Seeing the Claude API cost-optimization workflow carried out from start to finish, in a form that can be run, is possible through a worked example that Anthropic publishes. It is fetched when the full write-up is needed, whereas the Pricing page and the guide "Optimizing for cost and intelligence" are mandatory before sizing savings. The example is the cookbook titled "Cost optimization on the Claude API", found at `https://platform.claude.com/cookbook/cost-optimization-cost-optimization`.